Claude Managed Agents (beta) is not eligible for Zero Data Retention (ZDR). One exception exists: self-hosted Managed Agents under Legacy ZDR, where self-hosted means that the whole service runs on the customer's own infrastructure. A session in Managed Agents, meaning a running agent instance performing a task, is a stateful resource. Its transcript persists until the developer deletes it.